A Claude API Priority Tier commitment is made for a specific model version. The model version is one of the commitment's terms, next to input tokens per minute, output tokens per minute, and duration. A commitment could, for example, name Claude Opus 4.8, one of the models that support service tiers on the Messages API. Priority Tier gives requests precedence over all others, and it is open only to organizations that already hold a commitment, since new ones are no longer sold.